**Managed `PostToolUse` hooks and rewrites**

Managed `PostToolUse` hooks in Claude Code can return a rewrite, and version 2.1.334 (December 1, 2026) changed what happens when the tool can't use it. In that case Claude receives an error stating that the rewrite couldn't be used. A hook keeps its rewrite by returning it in the tool's own output shape.